**Q: I ran `doctor` on my Claude Enterprise MCP tunnel client to confirm it uses our forward proxy, and the `path` lines say `SKIP`. I figured everything must say `OK`. Did it fail?**

`SKIP` is the normal start of the `path` lines. They begin that way because the `auth` check is what tests the connection.

The `doctor` command shows how the tunnel client connects to Anthropic. Its forward proxy check passes when both `relay.anthropic.com` hostnames meet two conditions:

- The hostname has a `path` line that names the forward proxy.
- The hostname has an `auth` line that starts with `OK`.

If either hostname misses a condition, stop, fix the cause, and run the command again.